**Keeping a Foundry key out of a shared Python file**

Amara and two classmates share a Python project that generates practice questions with Claude through Foundry. Before every commit, Amara deletes the key she pasted into the file, and afterwards she pastes it back in. Twice she has forgotten the second step and broken her own run.

The Anthropic Python SDK makes that routine unnecessary. On the Foundry client, `AnthropicFoundry`, the `api_key` argument defaults to the `ANTHROPIC_FOUNDRY_API_KEY` environment variable. Amara sets that variable to her key in the environment where the script runs and leaves `api_key` out of the constructor:

```python
from anthropic import AnthropicFoundry

client = AnthropicFoundry(
    resource="my-resource",
)
```

The `resource` argument still names the project's Foundry resource. Passing `api_key="..."` explicitly remains possible; the value in `ANTHROPIC_FOUNDRY_API_KEY` is the default for that argument.